Two active work items appeared in the MCP Server Card Working Group charter of 2026-03-26. One was a reference implementation in Tier-1 SDKs, aimed at end of April and not yet assigned a champion. The other was a Draft proposal championed by @dsp-ant and aimed at end of March: pull request 2127 in the modelcontextprotocol/modelcontextprotocol repository, known as SEP-2127, "MCP Server Cards".